**`resume=session_id` for rewinding after a session ends (Python)**

The `resume` option of `ClaudeAgentOptions` lets the Python Claude Agent SDK reopen a finished session so that you can rewind files to a stored checkpoint. Read `session_id` from the `ResultMessage` during the original run. The new client needs `enable_file_checkpointing=True` as well, and an empty prompt opens the connection. Call `rewind_files()` from inside the `receive_response()` loop, then break. Here `target.id` is a saved checkpoint UUID, taken from a prompt that started a turn.

```python
async with ClaudeSDKClient(
    ClaudeAgentOptions(enable_file_checkpointing=True, resume=session_id)
) as client:
    await client.query("")  # Empty prompt to open the connection
    async for message in client.receive_response():
        await client.rewind_files(target.id)
        break
```